**Q: I'm new to the command line and need pictures of some PDF pages, sometimes just the first few. What should I run?**

Use pdftoppm from poppler-utils, which converts PDF pages to images. The pdf skill's REFERENCE.md in Anthropic's anthropics/skills repository gives three examples:

```bash
pdftoppm -png -r 300 document.pdf output_prefix
pdftoppm -png -r 600 -f 1 -l 3 document.pdf high_res_pages
pdftoppm -jpeg -jpegopt quality=85 -r 200 document.pdf jpeg_output
```

The first command makes PNG images at resolution 300, set with `-r`. The second raises the resolution to 600 and uses `-f 1 -l 3` to convert only pages 1 through 3. The third produces JPEG files at resolution 200, with the quality set to 85 through `-jpegopt quality=85`.